For an agent to run a program bundled in one of its skills, the file needs executable permissions inside the self-hosted sandbox. With Claude Managed Agents (beta), who sets them depends on who fetched the skill. The prebuilt CLI and SDK workers carry over the permissions stored in the bundle during extraction, whereas a skill that your own code downloads needs them applied by you. The worker's download location follows the pattern `<workdir>/skills/<name>/`, where `<workdir>` is the worker's working directory and `<name>` is the skill.